**Thirteen operations under `/chat/spaces`**

Thirteen Zoom Team Chat API operations share the path prefix below, as counted by the Zoom plugin's Team Chat reference.

```
/chat/spaces
```

Five of them handle spaces directly: list, create, get, update settings and delete. Two deal with admins, two with channels, three with members and one with the owner. The reference collects all thirteen under a single tag, its term for a group of endpoints, called Shared Spaces.